**Exercise: predict the output of an Anthropic Python SDK middleware chain**

Read this program and write down the four lines it prints, assuming the request succeeds on its first attempt. Each function is a middleware: the SDK hands it the outgoing request and `call_next`, which forwards the request to the next handler.

```python
from typing import Any

from anthropic import Anthropic, APIRequest, APIResponse, CallNext


def logging_middleware(request: APIRequest, call_next: CallNext) -> APIResponse[Any]:
    print("logging: before")
    response = call_next(request)
    print("logging: after")
    return response


def timing_middleware(request: APIRequest, call_next: CallNext) -> APIResponse[Any]:
    print("timing: before")
    response = call_next(request)
    print("timing: after")
    return response


client = Anthropic(middleware=[logging_middleware, timing_middleware])
client.messages.create(
    model="claude-opus-5-6",
    max_tokens=1024,
    messages=[{"role": "user", "content": "Hello, Claude"}],
)
```

**Answer.** The lines are `logging: before`, `timing: before`, `timing: after`, `logging: after`. Registration order is execution order, and every middleware wraps its successor. Whichever function is listed first is therefore the first to handle the request and the last to handle the response.

**Variation 1.** The client is created with `middleware=[logging_middleware]` only, and the call goes through `client.with_middleware(timing_middleware).messages.create(...)`. What changes?

The four lines stay the same. Python puts middleware added for one request behind the client's own, so logging still encloses timing. All the Anthropic SDKs behave this way apart from C#.

**Variation 2.** The client is also given a replacement HTTP client through `http_client`. Are any lines skipped?

None are. A custom HTTP client is not a route around middleware. It receives the request once both "before" lines have printed, because a request gets to the HTTP client only after the "before" code of the entire chain has run.